**Open auto-memory folder in Claude Code**

**Open auto-memory folder** is an option that can appear when you run `/memory` in Claude Code. Auto memory is the set of notes that Claude writes for itself based on your corrections and preferences, and `/memory` opens what has been saved. If the option is listed, selecting it gives you access to the markdown files, which you can read, edit, or delete.